Switching an admin script from a stored Admin API key to a short-lived `org:admin` access token can affect how the credential is sent to Claude Platform. A key may travel in `x-api-key`, which is offered as an alternative for keys. The form that suits both keys and tokens is the bearer form, so a script that uses it keeps the same header after the switch:

```
Authorization: Bearer <credential>
```